A former project's idle workspace should be archived, and an invite still pending for a role that was filled by someone else should be deleted. An API key that has gone unrotated for a long time is due for rotation, along with a look at its usage and at its expiration in the `expires_at` field. Together with regular audits of member roles and permissions, and descriptive names and descriptions for workspaces and keys, these tasks make up the recommended best practices for the Claude Admin API.